**My Claude session on Android expired and I got signed out. Do I have to rebuild all the home screen widgets Claude made for me?**

Probably not. If you sign back in to the same account within 30 days, the widgets usually come back by themselves. What you entered into them, such as counts and lists, doesn't return, because signing out or having your session end erases it.

Otherwise, you restore each widget by hand: open it in Artifacts in the Claude app, tap "Allow" if it asks, and choose it again on your home screen. Claude-made widgets for Android are in beta on the Pro, Max and Ultra plans.